**Does our Priority Tier commitment on Claude Haiku 4.5 cover us once we switch to Claude Haiku 5.5?**

No. Claude Haiku 5.5 doesn't support Priority Tier, so you can't count on it for traffic sent to `claude-haiku-5-5`.

An organization that holds a Priority Tier commitment on Claude Haiku 4.5 needs to plan capacity separately for the migration. Treat it as a task apart from the code changes: replacing the model ID and updating request parameters doesn't address it. For timing, Anthropic's Model deprecations page shows how long Claude Haiku 4.5 stays available.